**Zero data retention (ZDR): which features are candidates**

Zero data retention (ZDR) might apply to a Claude API or feature that works without storing customer prompts or responses; not needing storage makes a feature a candidate rather than guaranteeing eligibility. Other features cannot work without storage. For those, Anthropic retains only what is technically necessary, purges it on the shortest practical time to live (TTL), and aims to give customers control over the length of retention.